**Q: I present to an investment committee, and someone always asks where a number came from. Am I right that Hebbia's answers can be traced back?**

That matches what Hebbia says about its product. Hebbia is a financial services AI platform powered by Claude, and its Claude Marketplace listing includes a capability named "Sources and audit." The description reads: "Every answer traces to its exact source, so the work holds up in front of clients and committees."

The claim covers every answer, and the stated purpose is the situation you describe, where work has to stand up before a committee or a client. This is the listing's description of Hebbia's behavior.